The refusal branch of the evaluation function in Anthropic's Python ticket routing example runs when `message.stop_reason` is `"refusal"`, meaning Claude declined the ticket. It fills the four return positions with an empty summary, an empty intent, `False` for correctness, and the call's usage. Scoring the refusal as a wrong classification keeps one declined ticket from halting the evaluation. Usage is read before the check and is still returned, because some refusals are billed.

```python
usage = message.usage
if message.stop_reason == "refusal":
    return "", "", False, usage
```